**Q: I've drafted a new paragraph for our employee handbook, and I'm worried it will clash with something elsewhere. Can the Employment Legal plugin for Claude check that, and what do I say to it?**

The handbook-updates skill in the Employment Legal plugin is built for this. It diffs the proposed handbook change against the current version, which means it compares the two texts to find the differences. It flags ripple effects of the change, along with impacts on state supplements, the policy additions for places where the law differs. The skill is used when a user says things like "update the handbook", "add this to the handbook" or "handbook change", so any of those phrases fits your request.